A request that arrives with only a part and a quantity, and no intake form behind it, can still be quoted. Those two values are kept as the user gave them, while all remaining fields are null and go onto the missing register. Pricing proceeds from the best available basis, which gets a label, and any recorded placeholder rate is treated as a set rate. This minimal-intake handling is defined in quote-build, the make-to-order quoting skill of the Claude for Manufacturing plugin.